**Putting `system` and `tools` back when the thread can't continue**

Normally, a request that continues a paused turn on a Claude API message thread omits `system` and `tools`. That changes when the continue request fails with a `thread_` error code and you resume with the whole conversation instead. Then you send `system`, `tools`, the earlier turns and the complete blocks, and you reuse the token and the beta headers. You can do so without `thread` or in a new thread, though a new thread doesn't lift the restriction on fields that can change. These rules belong to Resumable Messages, which is in beta.